# The deal-team-summary skill: purpose and audiences

The `deal-team-summary` skill belongs to the corporate-legal plugin, also called the Corporate Counsel Plugin, in Anthropic's GitHub repository anthropics/claude-for-legal. It takes the findings produced during M&A due diligence and gathers them into a briefing for the deal team. Leadership receives an exec summary, and the people doing the work receive a working summary.

The skill starts from an observation about readers: "The deal lead doesn't read 200 findings." What the lead actually reads is what is material, what has changed since the previous brief, and what needs a decision. The skill therefore compresses diligence output to the level that suits whoever will read it.

Three default audience tiers put that idea into practice. Findings carry a severity colour of red, yellow or green. A board member or exec sponsor gets the top 3-5 material issues, their impact on price or structure, and the items awaiting a decision, and is spared category detail, green findings and process. The deal lead gets every red and every yellow, along with progress, decision items and next steps, but not the detail of green findings. The working team gets everything, including full findings, status by category and gaps, with nothing withheld. When the audience is not obvious, the skill tells Claude to ask which tier applies.

Compression does not extend to judgment. The skill does not decide what counts as material; it reports the materiality calls made when the findings were extracted. It does not choose what the deal team should do about a finding, and only brings the decision to the surface. It also does not distribute the brief: Claude drafts it, and a human sends it.